**Only one Docker Compose host serves our MCP tunnel. Can it stay up through an upgrade? And is there anything to write down for our Kubernetes install?**

Yes to both. For a Claude Enterprise MCP tunnel on a single Docker Compose host, there's a procedure for applying the change with no gap, which keeps that host serving. If you don't need that, apply the change the regular way.

On Kubernetes, deploy with the new release's chart version and chart digest, and record both values, because later changes to the install require them. Whichever setup you're upgrading, finish by testing the tunnel with a tool call.